**Amazon Bedrock additions in the Anthropic Java SDK**

Amazon Bedrock support in the Anthropic Java SDK grew in two releases published on the same day, 2026-12-16. Version 3.23.0 added IAM user and root user caller types for Amazon Bedrock. Version 3.24.0 added support for token counting on the SDK's Bedrock client.